**`prefix_mismatch_behavior` in production on Claude Fable 5.2**

`prefix_mismatch_behavior` decides what happens when a Claude Fable 5.2 thinking block is sent back after the content before it changed. The default, `"error"`, returns a 400 error. The alternative drops the affected blocks and continues, and it needs the `thinking-binding-controls-2026-08-01` beta header:

```text
prefix_mismatch_behavior: "drop_block"
```

Use `"drop_block"` only as a stopgap while fixing the edits, since dropping blocks can raise output tokens. Monitor the 400 errors or the `input_transformations` entries, depending on the value chosen.